Anthropic's SDK tool runner, still in beta, is the default way to build an agent with custom tools on the Claude Messages API. It drives the agentic loop (call the API, execute the tools Claude requests, send back the results), so it is recommended over a hand-written loop. Four needs override that default: human-in-the-loop approval of tool calls, custom logging, conditional execution, and async tools, which are slow calls answered right away with `status: "running"`. An agent with any of these needs should use a manual loop.